Ravi administers developer tooling at a company that runs on AWS, and he wants Claude Code to connect through Amazon Bedrock. He types `/` in a session, scrolls the command menu, finds nothing about Bedrock, and starts to think he must assemble the configuration by hand.

The command exists but isn't listed yet. `/setup-bedrock` opens an interactive wizard in Claude Code that configures Amazon Bedrock authentication, region, and model pins. It stays hidden from the command menu until `CLAUDE_CODE_USE_BEDROCK=1` is set, so Ravi has to type the name in full.

```
/setup-bedrock
```

There is a second way in for the new hires he onboards. First-time Amazon Bedrock users can also reach the same wizard from the Claude Code login screen, without typing the command.